**Q: Where's the button to record a skill in Cowork? And how do I bail out if I mess up?**

Open Cowork in Claude for Mac (Pro, Max, Ultra, or Team plan). There are two entry points:

1. Click the "+" button in the composer and select "Record a skill."
2. Go to your skills, click "Add," and select "Record your screen."

From either one, click "Start recording" and do the task the way you normally would. Click "Done" when you've finished, and Claude reviews the recording to propose a skill. If you make a mess of it, click "Discard," which throws the recording away without creating anything. Everything on screen is captured, so don't type passwords or show sensitive information.